**How Claude finds and reads YouTrack issues**

To locate issues in YouTrack, Claude can use `search_issues`, and for saved issue searches there is `get_saved_issue_searches`. Reading an issue is covered by `get_issue`, its comments by `get_issue_comments`, and the schema of issue fields by `get_issue_fields_schema`. These five tools for finding and reading issues come from the YouTrack plugin, which is listed in the Claude marketplace and connects Claude to YouTrack.